**How can I tell whether a 400 after a Claude model switch is a preserved-thinking binding failure or something else?**

Read the error text. If the newly selected model rejects the `thinking` configuration on your request, the Claude API returns a 400 from request validation, and the message names the offending field. That is a request-shape problem, not a binding failure, where replayed thinking blocks no longer match the conversation before them.

Don't respond by trimming the history or removing thinking blocks. Resend the same `messages`, and choose a `thinking` setting and message shapes that every model in your route accepts. The one allowed change to `messages` is omitting `role: "system"` messages for a model that doesn't take them, such as Claude Sonnet 5.